**`stop_reason: "refusal"` after a failed answer check**

`refusal` is the `stop_reason` that a Claude Messages API response carries when Claude declined to respond. If the application's check on the answer fails and this value is present, the request can be retried on another model. `max_tokens` has its own fix, a higher limit. Every remaining value, such as `end_turn`, leaves two options: send the request again or report the failure.